**Q: Besides pixels, does a Zoom Video SDK raw frame tell me its size, orientation or timing?**

It reports all three. The Zoom Video SDK's `YUVRawDataI420` class, the frame type passed to `onRawDataFrameReceived()`, has four metadata methods. `GetStreamWidth()` and `GetStreamHeight()` give the frame width and height, each as an `unsigned int`. `GetRotation()` also returns an `unsigned int`, with a value of 0, 90, 180 or 270. `GetTimeStamp()` returns the frame timestamp as an `unsigned long long`. The Windows raw capture example in the partner-built Zoom plugin of anthropics/knowledge-work-plugins reads width and height on every frame, using them to calculate buffer sizes and to detect a change of resolution.